**Q: Writing a retrospective on an older integration that used Claude Sonnet 3.7. Where can I find how it performed and what's been published on its safety?**

Both topics are in the Claude Sonnet 3.7 System Card, Anthropic's document on that model, which contains performance and safety details. The address is:

https://www.anthropic.com/claude-3-7-sonnet-system-card

Take care with the word order when citing it. The title reads "Sonnet 3.7", yet the URL places `3-7` ahead of `sonnet`. That is the reverse of a link like https://www.anthropic.com/claude-sonnet-4-6-system-card for Claude Sonnet 4.6, where the model name precedes the version. Paste the exact Claude Sonnet 3.7 link above into your retrospective.